Form mode and URL mode are the two elicitation modes defined by Model Context Protocol (MCP) proposal SEP-1036, created on 2025-07-22. Form mode is in-band: servers request structured data from users, with optional JSON schemas to validate the responses. It is the capability that already existed, and the proposal gives it a name. URL mode is out-of-band: servers direct users to external URLs for sensitive interactions that must not pass through the MCP client. SEP-1036 is Final, and the current specification is authoritative.